**Residual risk with async tools**

Residual risk is what's left once an application using async tools on the Claude Messages API (slow calls answered as `"running"`, results sent later) enforces approvals in code. Tool output can't defeat those checks. It can still influence which approved step Claude picks, which listed value it uses, and the timing. Three practices reduce that influence: treating output as untrusted, labeling where third-party text came from, and escaping angle brackets. None of them eliminates it.